Elevator fault diagnoses take patience: the agent on Claude Haiku 4.5 pulls sensor histories and service notes for many turns, then asks a stronger model for help around turn 8. A teammate proposes prompting it to ask at turn 2 so that advice arrives sooner.

Sooner can be worse for this workload. The agent uses the advisor tool (beta, Messages API, header `advisor-tool-2026-03-01`), where an advisor model reads the conversation so far and gives the executor model a plan. A nudge can trigger that call before the executor has read the problem or gathered context, and the early call can take the place of a better-timed one. In Anthropic's tests of a turn-2 nudge, workloads whose first call normally came at turn 7 or later showed a correlated drop of 3 to 4 percentage points in task performance.

If the agent reliably calls from turn 8, set `NUDGE_TURN`, the loop's reminder-turn constant, above 8.